**Q: What PK and PD detail does the clinical-trial-protocol skill put in a drug protocol?**

Section 6.1 of the clinical-trial-protocol skill (Anthropic's anthropics/healthcare repository) includes a pharmacokinetics summary, if known, in four parts:

- Absorption covers route-specific bioavailability, Tmax (time to peak concentration) and food effects.
- Distribution covers volume of distribution (Vd), protein binding (%) and tissue distribution.
- Metabolism covers metabolizing enzymes (CYP450 isoforms), active metabolites and drug-drug interaction potential.
- Excretion covers elimination half-life (t1/2), the primary route of elimination (renal or hepatic) and renal or hepatic impairment considerations.

Pharmacodynamics is likewise included only if known. It addresses the dose-response relationship, time course of effect, target engagement biomarkers and duration of action.